**`workflows` and `system` travel together in a migration**

`workflows: {"type": "enabled"}` is the normal choice when a Claude Managed Agents (beta) agent goes from `coordinator` to `multiagent_20261001`; the exceptions are unwanted workflows or a cost that must stay low. With it enabled, the same `agents.update()` call also carries a `system` prompt line saying when to start a workflow run, a background job of many agents. Arguments for such a call in the Python SDK:

```python
system="You coordinate engineering work. For a change across many files, start a workflow run that reviews them in parallel.",
multiagent={
    "type": "multiagent_20261001",
    "subagents": {"type": "enabled", "predefined_agents": [reviewer.id]},
    "workflows": {"type": "enabled"},
},
```